After a trade-show pilot ended, Idris wrote one Python helper called `retire` for the containers that held his agents' logins. He annotated it with a single return type, then found two candidate calls and could not tell whether they were aliases.

They are separate methods. Vaults, the beta resource in the Anthropic Python SDK that credentials are nested under, have both a delete and an archive call, with different HTTP requests and different return types:

```python
deleted = client.beta.vaults.delete(vault_id)
archived = client.beta.vaults.archive(vault_id)
```

`client.beta.vaults.delete(vault_id)` sends DELETE /v1/vaults/{vault_id} and returns a `BetaManagedAgentsDeletedVault`. `client.beta.vaults.archive(vault_id)` sends POST /v1/vaults/{vault_id}/archive and returns a `BetaManagedAgentsVault`, the same type that `retrieve` returns. Idris's helper therefore needs to pick one call, or handle both result types.